**Do stale plugin entries need filtering before a Claude Tag update?**

No filtering is required. A value in a Bundle's plugin list can go back into an update unchanged, even when it is a claude.ai-stored entry that isn't a plugin ID, a plugin later hidden from members, or one that stopped loading after deletion, content scanning, or its marketplace being hidden. Such values come from Get Bundle Plugins in the Claude Tag API (beta; Claude Enterprise organizations only). That read tells you what the Bundle holds. It carries no indication of whether a given plugin actually loads.